**Writing alerts for Claude Managed Agents. I was going to treat every workflow run limit as fatal and page on each one. Reasonable?**

Not quite, since the per-run limits have different outcomes. A workflow run is one execution of a program the agent wrote to coordinate many agents (dynamic workflows, currently in beta).

* **More than 1,000 agents requested:** the server doesn't start another agent, and the run ends with `thread_limit_error`.
* **Lifetime reached:** the run ends with `timeout_error`. The lifetime is 24 hours unless the agent set a different one.
* **64 threads working at once:** nothing ends. The run holds off on creating threads until one finishes. The API doesn't guarantee the number 64.

Alert on the two error types and leave the concurrency case alone.